**Halting versus carrying on when no tool may run**

Some endings of a streamed Claude response mean the agent loop should halt, and one means it should proceed, yet none of them permits executing a tool whose input arrived through `eager_input_streaming` (unbuffered, and possibly cut short). The loop continues the turn, skipping all tool execution, when `stop_reason` is `pause_turn`. It stops outright, again leaving tools untouched, when the value is `refusal`, and `schema_enforcement_failed` is handled the same way.